Fewer tool calls is the result to look for once a Claude app's prompt has been edited on the prediction that repeated lookups will disappear. If the eval runs show the number of tool calls falling, the prediction has been borne out. If only the cost moved, it has not. Within an eval-driven cost-reduction search, this comparison between the predicted cause and the measured behavior is the mechanism gate, one of three adoption gates that a candidate must pass.